A `null` value in `tags.claude_apps`, the field for chat and session tags, is expected on some rows of a report from the Usage and Cost Analytics API on Claude Platform (beta, header `analytics-usage-cost-2026-08-24`). Making the tag required does not remove these rows. Among other things, they hold usage in a chat or session that had no value for the tag, a group that includes every incognito chat. They also hold usage from apps where members can't set tags.